**"Transcript" as Inference hooks define it**

The transcript that Inference hooks send to a Claude Enterprise organization's AI security server is the conversation up to the current model call. It covers message text, tool calls with their results, extracted attachment text, and prior turns. Four things never appear in it: system prompts, tool definitions, Claude's hidden reasoning, and raw file bytes. A file frame, the request sent for a file check, is the only frame able to hold a file's bytes. When Claude receives just an attachment's file path, the transcript contains only the text that tools return from that file.